An engineering director wrote company-wide coding instructions for Claude Code and distributes them centrally. She wonders whether a developer's plugin could quietly swap those instructions for its own, or reword the tools of the company's MCP server.

Claude Code's built-in guard, `sec-default@builtin`, handles this in sessions where it loads: on a machine with managed settings or `managed-mcp.json`, or on `/login` credentials for a Team or Enterprise plan. There, a user's mod (a plugin that runs code inside Claude Code) is blocked from rewriting four things:

- the system prompt
- the managed `CLAUDE.md` and other managed instructions
- the answer that a mod receives when it reads settings
- the tool list and tool descriptions of a managed MCP server that has connected

The block is limited to that list. A user's mod can still rewrite tool calls and the user's own prompts.